After reading about mapping old code, extracting its business rules, and comparing old and new outputs, a solutions engineer at a wealth manager asks whether she has to assemble that workflow herself. She does not have to start from nothing. Anthropic's guide "The AI investment firm" says Anthropic's code modernization plugin packages the legacy-modernization steps it describes. Those steps include Claude mapping a legacy system and pulling out its business rules, then upgrading, porting, or rebuilding it with old and new versions run side by side. For other kinds of work, the guide points to more ready-made plugins in three places: the plugin directory, the financial services marketplace, and the knowledge work marketplace.